Finding local UK tradespeople and booking fixed-price jobs from inside Claude is handled by a plugin with two listed tools. One is `findTradespeopleV1` and the other is `bookExpressJobV1`. Together they make up the tool list of the Checkatrade plugin, whose fixed-price options for common, straightforward jobs go by the name Checkatrade Express.